**Q: We run hundreds of ads and rewriting the weak ones eats whole afternoons. What did Anthropic's marketers build for that problem?**

Anthropic's Growth Marketing team built an agentic workflow for it, as reported in the July 24, 2025 article "How Anthropic teams use Claude Code". The workflow processed CSV files containing hundreds of ads, identified the underperformers, and generated new variations that stayed within strict character limits. It relied on two specialized sub-agents. Anthropic said the system produced hundreds of new ads in minutes instead of hours, and offered it as an example of custom automation that would traditionally require dedicated developer resources or expensive software.